An ID that appears in a usage report but not in the results of the Claude API's Service Accounts endpoints can belong to an Anthropic-managed service account, for example one that runs Claude Managed Agents sessions. The legacy Messages usage report, `GET /v1/organizations/usage_report/messages`, can show such IDs when grouped by service account, while requests made without any service account show `null`. The response field that carries these values is `service_account_id`.